Anders manages desktops for a Nordic engineering consultancy that standardized on `eu.` inference profiles. So far he has relied on an onboarding note asking staff to pick only models whose IDs begin with `eu.`. The note does nothing for sub-agents, which request models without a person choosing from the picker.

In Claude Desktop on 3P with Amazon Bedrock, the model list does this job. To limit the models that sessions and sub-agents run on to one prefix, an administrator sets `inferenceModels` to Amazon Bedrock inference-profile IDs with that prefix only. Anders fills the list with `eu.` IDs and leaves out every `global.` or `us.` entry. A sub-agent then uses a listed ID or the session's own model. Without a list, a new session can start on a `global.` profile, and a sub-agent asking for a tier alias such as `opus` can change prefix.